**Q: Is it true that leftover TODOs and template boilerplate count as warning signs when claude-md-improver reviews a CLAUDE.md file?**

Yes, both are on its list. The quality criteria of the claude-md-improver skill, part of the CLAUDE.md Management plugin in anthropics/claude-plugins-official, name seven red flags:

- Commands that would fail, because of wrong paths or missing dependencies
- References to deleted files or folders
- Outdated tech versions
- Copy-paste from templates without customization
- Generic advice that is not specific to the project
- "TODO" items that were never completed
- Duplicate information across multiple CLAUDE.md files

The last flag looks beyond a single file, so a project with several CLAUDE.md files can trigger it by repeating the same information in more than one.